A `tool_result` block answers one `tool_use` block from the Claude API bash tool. It carries the call's ID in `tool_use_id` and the command output, or a restart confirmation, in `content`. Build exactly one for each bash call in Claude's response, then send the whole set in the next `user` message. In Python, with `content` as the `tool_use` block, `result` as its output and `tool_results` as a list:

```python
tool_results.append(
    {"type": "tool_result", "tool_use_id": content.id, "content": result}
)
```